**Q: One of my variants has no computed mass. I figured I'd put 0 in as a placeholder in the claude-for-manufacturing variant manifest so the column isn't empty. Harmless, right?**

It is not harmless. The variant manifest contract in Anthropic's claude-for-manufacturing plugin says a property the model could not compute is absent, not zero. A variant with `mass: 0` reads as massless rather than unmeasured, and it would win a lower-is-better weight criterion outright. The fix is to omit the property.

A row's `properties` object holds whatever values the model could compute, such as mass, volume and bounding box, and each value carries its unit in a `uom` field:

```yaml
properties:
  mass: { value: 0.412, uom: kg }
  volume: { value: 152.6, uom: cm3 }
  bounding_box: { x: 180, y: 96, z: 42, uom: mm }
```